For the most thorough pass that Claude's Code Review offers, an Owner has to accept the longest review time and the highest cost among the three available levels. Anthropic's Claude changelog gives this option the name Deep. It is listed with two other review levels, the lighter Quick and the default Standard, both of which take less time and cost less.